**I was going to send reminders to admins for every control marked `not_attested` or `attestation_not_enabled`, since they sound like the same thing. Are they?**

They aren't, and a reminder only makes sense for one of them. Both values appear in a control's `status` in the Compliance API security posture response (`GET /v1/compliance/organizations/{organization_id}/security_posture`), and both describe a manual control, meaning one that only a person can check.

`not_attested` marks a manual control that is open to attestation but has none in effect right now. `attestation_not_enabled` marks a manual control that no one in the organization is able to attest to. Reminding admins about a control with that second status would ask for something nobody there can do.